**Saving my train/test assignment for a Claude eval hill-climb. Do I copy case IDs from my original dataset?**

Copy them from the baseline results instead. The IDs you record in `_state.json` must match exactly what appears in the `prompt_id` field of `baseline/results.jsonl`.

The two can differ. A runner that sanitizes ids so they work in file paths keys its result rows on the sanitized form, and in that case the sanitized form is what belongs in `_state.json`.

Fix the split once and leave it unchanged for the rest of the loop. The time for a re-draw is before round 1, when the baseline shows train and test means that disagree beyond noise.